The code execution tool on the Claude API returns a `container` in its responses, and that container's ID determines whether files outlive a pause. When a response stops with `pause_turn` (the API paused its server-side loop on a long-running turn), the continuation request should send the ID back. A continuation that omits the ID runs in a new container, and files from earlier in the turn are lost.